When journal entries sync from TRES Finance to an ERP system, problems can be checked on either side of the sync. Beforehand, the aim is to preview the entries and catch misconfigured transactions, which is what ERP Pre-Sync (`PRE_SYNC_JOURNAL`) is for. Afterwards, the aim is to confirm what the ERP was really sent and look for failed syncs, and the audit trail for that is ERP Post-Sync (`POST_SYNC_JOURNAL`). Both recommendations come from tres-report-advisor, a skill in the TRES Finance plugin for Claude Code.